The **Google Cloud sign-in** row in Claude Code's `/status` output reports the state of in-app Google sign-in, where developers sign in to Google Cloud from Claude Code under the organization's Enterprise Admin Console settings. After a successful sign-in, the row shows `signed in`, `accounts.google.com`, and the developer's Google account. One condition applies to the account: if the administrator filled in **Google OAuth scopes** on the **Connection** page, the account appears when those scopes include `openid` and `email`.